**Our Google Cloud credential file references our company's own token service, not a Google host. How do I get Claude Code to accept it?**

List that host in `CLAUDE_CODE_GOOGLE_CREDENTIAL_HOSTS`. This variable names the hosts, in addition to Google's, that Claude Code will accept in your Google Cloud credential file. Separate entries with commas and write each as `host` or `host:port`:

```bash
export CLAUDE_CODE_GOOGLE_CREDENTIAL_HOSTS="tokens.example.com,tokens.example.com:8443"
claude
```

Only add a host if it really is your company's token service. Where you set the variable matters too: use the environment that starts Claude Code, or endpoint-managed settings. It requires Claude Code v2.1.341 or later.